List Workspaces For Service Account, the Claude API endpoint at `GET /v1/organizations/service_accounts/{service_account_id}/workspaces`, returns memberships only while the service account is active. For an archived service account, a request sent without a `page` cursor returns an empty list. A request that does include a `page` cursor behaves differently: archiving makes the cursor stop matching, and the result is a 400 invalid-request error.